**Collecting thinking and answer into separate strings**

*TypeScript, Claude API stream. Want two buffers: reasoning and reply. Which fields?*

Switch on `event.delta.type` inside `content_block_delta` events. A `"thinking_delta"` holds its content in `event.delta.thinking`, while a `"text_delta"` holds its content in `event.delta.text`:

```typescript
let reasoning = "";
let reply = "";

const stream = client.messages.stream({
  model: "claude-opus-5-6",
  max_tokens: 64000,
  thinking: { type: "adaptive", display: "summarized" },
  messages: [{ role: "user", content: "Compare two sorting algorithms" }],
});

for await (const event of stream) {
  if (event.type === "content_block_delta") {
    switch (event.delta.type) {
      case "thinking_delta":
        reasoning += event.delta.thinking;
        break;
      case "text_delta":
        reply += event.delta.text;
        break;
    }
  }
}
```

Keep `display: "summarized"` in the request. On Claude Opus 5.6 the default omits thinking text, which would leave `reasoning` empty.